An IT director preparing a budget talk wants a real example of how many small tools employees might build with Claude, and what kinds.

Klaviyo supplies one. According to Anthropic's December 9, 2026 announcement of the Explore page, Klaviyo's teams had made more than 7,000 artifacts that year. Artifacts are things people make by describing them to Claude. The Klaviyo examples named were dashboards for tracking Black Friday and Cyber Monday metrics, internal calculators, and playbooks for handling customer escalations.

The director can pair that figure with a point Anthropic made in the same announcement: as a team makes more artifacts, it can get harder to find the most useful ones. Explore gives companies on Team and Enterprise plans their own page for finding what coworkers share, and admins can feature the most useful artifacts at the top.